Aisha has just joined a commercial property agency as an office manager. She doesn't yet know which colleagues and groups share the agency's customer system, and she would like to see that from Claude. The system is Attio, a CRM (customer relationship management system).

The Attio integration for Claude includes three workspace and identity tools: list-workspace-members, list-workspace-teams and whoami. The first two concern the members and the teams of an Attio workspace, which is what Aisha is asking about, and whoami is the identity tool.

These three are among 23 tools named in the Attio listing in the Claude marketplace. The remaining 20 deal with records and attributes, notes, tasks, emails, call recordings and meetings. To use them, Aisha opens the Attio listing and selects "Add to Claude", which opens in a new tab.